Knowing which security issue to fix first is the purpose behind scoring confirmed issues with CVSS. In Rubrik Code Guardian, the AI code security service that runs on Claude and is sold through the Claude Marketplace, this scoring is the work of the feature listed as ranked findings, which hands the team confirmed issues already scored so priorities are clear.